With the document lookup accidentally switched off, a film-archive assistant on the Claude API still passed most of its tests. The questions ask who directed famous movies and when they premiered.

Such eval cases are answerable from memory. When a case concerns real, named entities, a model may answer from parametric memory, the knowledge it already holds, even though the eval's intent is to test retrieval or tool use. A pass then shows recall and says little about the lookup.

If the goal is to learn whether the model can do the work, the subjects need to be obscure or synthetic enough that recall alone doesn't carry the answer. The developer could ask about little-known holdings, or add invented films to a test copy of the archive and ask about those. For large sets, a per-case auditor prompt marks this problem with the `answerable_from_memory` flag.